Inside a coin dealer's cataloguing script, each request to Claude is one long string with speaker markers spliced around the coin's details. The script stops working when the `anthropic` Python SDK goes to 1.x. The markers are the constants `HUMAN_PROMPT` and `AI_PROMPT`, and the string is sent through `completions.create`. All three break on 1.x, which removed long-deprecated surface from the SDK.

Their replacement is the Messages API, so every such call is ported to Messages and the two constants disappear from the imports and the prompt-building code. One part of the port is a judgment call: each ported request needs a model, and the project owner picks it. A developer doing the upgrade for the dealer should surface that choice for every ported call in the upgrade report, where the owner can confirm or change it.